**Q: Clicks from my Claude desktop agent land in the wrong spot, but only right after a `zoom`. My code offsets them by the zoomed region's corner. What's wrong?**

The offset is the bug. In the computer toolset (`computer_toolset_20260801`), a `zoom` call leaves the coordinate system alone. Claude's coordinates are always in the pixel space of the full screenshots your application returns, before a zoom and after one. Treat a `left_click` that follows a `zoom` exactly like any other click, relative to the full screenshot, and drop the region offset. While you are in that code, check your image sizes: screenshots must already fit the model's image limits at the moment your application sends them.